Searching for a library to connect his marina's berth-reservation software to an AI model, Callan keeps guessing at package names. The software is .NET, and he wants a throwaway experiment running before lunch.

The Anthropic C# SDK calls the Claude API from C#, and its package name is one word: `Anthropic`. The Claude API quickstart installs it into a fresh console project called `ClaudeQuickstart`:

```bash
dotnet new console -n ClaudeQuickstart
cd ClaudeQuickstart
dotnet add package Anthropic
```

The class that makes requests is named `AnthropicClient`. Callan replaces the contents of `Program.cs`, beginning like this:

```csharp
using Anthropic;
using Anthropic.Models.Messages;

var client = new AnthropicClient();
```

The constructor is called with no arguments. The SDK reads `ANTHROPIC_API_KEY` automatically, and when that variable isn't set it uses the credentials from an `ant auth login` sign-in. Once the request code is in place, `dotnet run` starts the program.